The lead-finder skill in Anthropic's Small Business plugin tells Claude not to write to the owner's CRM (customer relationship management system) without approval. Claude should state exactly what will be created, including the tag and the confirmation that nothing existing changes, and then wait for a yes. Creating the records and mentioning it afterward is the skill's example of the wrong order. Its reason is that an unwanted bulk import into a live CRM takes hours to unwind, and the owner has no undo button they can reach.